A reader triaging an invention disclosure gets the verdict first: PURSUE, INVESTIGATE or DECLINE, with a single plain-language sentence explaining why. Next comes a table scoring six screens with ✓, 🟡 or 🔴 and a line of reasoning apiece, covering novelty signals, obviousness flags, § 101 eligibility, public disclosure / bar dates, detectability and strategic value. After that are the open questions that could alter the outcome and a decision tree of next steps. This layout is the invention screen memo, which the invention-intake skill in Anthropic's claude-for-legal ip-legal plugin tells Claude to assemble.